**`isReplay` for capturing checkpoints (TypeScript)**

`isReplay` is the property that TypeScript Claude Agent SDK code checks to pick out file checkpoints from the response stream. With `extraArgs: { "replay-user-messages": null }` set, each replayed prompt that your app sent to start a turn has a UUID that works as a restore point. Tool results arrive as user messages with UUIDs too, but those aren't checkpoints. Capture `message.uuid` under this condition:

```typescript
if (message.type === "user" && "isReplay" in message && message.isReplay && message.uuid) {
  safeCheckpoint = message.uuid;
}
```